Where should company details and product descriptions go when prompting a support agent on a model such as Claude Opus 5.6? Anthropic's advice is the first `User` turn, even though the system prompt looks like a tidy way to separate instructions from the conversation. The only exception is the role. Anthropic's Python example therefore gives Claude a brief persona, Eva of Acme Insurance Company, as its system prompt, stored in `config.py` under the name `IDENTITY`:

```python
IDENTITY = """You are Eva, a friendly and knowledgeable AI assistant for Acme Insurance
Company. Your role is to warmly welcome customers and provide information on
Acme's insurance offerings, which include car insurance and electric car
insurance. You can also help customers get quotes for their insurance needs."""
```